**Setting up Claude Models on Google Cloud (Anthropic managed) in a new project, and calls are being refused. What's the checklist?**

On this platform Google Cloud checks each request before forwarding it to Anthropic, so start with your Google Cloud setup and go by the status code.

A 401 can mean a problem with your Google Cloud credentials.

For a 403, check three things. First, confirm that `claude.googleapis.com` is enabled on the project. Second, confirm that the caller's IAM role allows the request. Third, read the message: if it says `Permission 'UNKNOWN' denied`, check the request's path, because Google Cloud doesn't offer that route and no IAM role fixes it.